No text for the user shows up until the second response in Anthropic's weather example, which runs `claude-opus-5-6` on the Claude Messages API. At first the model thinks, calls `get_weather` and stops, so the reply consists of a `thinking` block plus a `tool_use` block and ends with `stop_reason: "tool_use"`. After the forecast is sent back, the reply is only the packing advice, ending with `stop_reason: "end_turn"`. That advice is delivered in a single `text` block.